Edits in Claude Code can be watched either for the code they contain or for the path they touch. For code such as `console.log(`, `eval(` or an `innerHTML` assignment, a suggested regex is `console\.log\(|eval\(|innerHTML\s*=`. For paths such as a `.env` file, `.git/` or `node_modules/`, the suggested regex is `\.env$|\.git/|node_modules/`. Both come from the file pattern tips in the `/hookify` command file of Anthropic's hookify plugin, and they are intended for rules with `event: file`, the type that matches Edit, Write and MultiEdit.